**Ordering results and identifying locally handled slash commands**

The first result delivered in a TypeScript Claude Agent SDK run is numbered 0, the second 1, and so on in delivery order; the number is in `result_index`. Some turns execute a slash command and never enter the model loop, and a host can learn which command ran by reading `local_command` on that turn's result message. Both fields date from version 0.3.268.